**`BetaManagedAgentsMemory`**

`BetaManagedAgentsMemory` is the object returned by the beta Retrieve a Memory endpoint of the Claude API on Amazon Bedrock. It represents a text document located at a path inside a memory store. In the example response, the location appears in `path`, the store in `memory_store_id`, and the text in `content`, which is `null` when the response uses `view=basic`. The object comes from this request:

```
GET /anthropic/v1/memory_stores/{memory_store_id}/memories/{memory_id}
```